**My database holds assistant turns with `fallback` blocks. Can I replay them as they are?**

*I save each response verbatim and resend it on the next turn.*

Yes, if the client that resends them has the client-side refusal fallback middleware, a beta feature of the Claude SDKs that retries refused requests on models you list. A `fallback` block marks a handover from one model to another, and the middleware removes these blocks from the history before each request goes out. Your stored copies can stay unchanged.

Without the middleware, a client sends the blocks as they are, and the Claude API then needs a `server-side-fallback` beta. The Rust SDK and the `ant` CLI don't have the middleware. Other blocks in a fallback turn may still need removing, depending on the SDK language.